**Q: My understanding is that the Observability Agent in the Claude Agent SDK cookbook only looks at a local Git repo through a single MCP server. Have I got that right?**

No, it uses two servers and reaches beyond local capabilities. "The Observability Agent" is recipe 02 of the Claude Agent SDK recipes in Anthropic's claude-cookbooks repository. It connects an agent to external systems through the Model Context Protocol (MCP), so that the agent becomes an active participant in DevOps workflows. The Git MCP Server supplies 13+ tools for repository analysis and version control. The GitHub MCP Server supplies 100+ tools for GitHub platform integration. The notebook is `02_The_observability_agent.ipynb`, with companion code in `observability_agent/`.